In a Zoom Cobrowse integration, the PIN displayed on screen and the PIN placed in agent links should be one and the same value. The interface should always display a single PIN under a clear label, for example "Support PIN". Both instructions appear in "Two Roles Pattern", a guide within the cobrowse-sdk skill of the partner-built Zoom plugin in Anthropic's knowledge-work-plugins repository.